# Troubleshooting: a Claude Code `/loop` won't stop, or stopped by itself

Claude Code's `/loop` repeats a prompt within a session in one of two modes. A self-paced loop has no interval, and Claude picks each delay. A fixed-interval loop, such as `/loop 5m`, follows a schedule. The mode determines how the loop ends.

**I pressed `Esc` or `Ctrl+C` and it keeps firing.** If the loop is fixed-interval, neither key stops it. The same holds for any task you scheduled by asking Claude directly. Ask Claude to cancel it:

```text
cancel the deploy check loop
```

Left alone, the loop ends 30 days after you started it.

**My loop is self-paced and still didn't stop.** `Esc` works on an empty prompt while the loop waits for its next iteration. `Ctrl+C` works while Claude is idle, except in a background session you've attached to, where you need `Esc`. A successful stop shows the notice `Pending wakeup cancelled`.

**The loop ended after the job was done.** This is expected in self-paced mode. Once the task is complete, Claude can call the `ScheduleWakeup` tool with `stop: true`, and the pending wakeup is cancelled immediately.

**The loop went quiet for no clear reason.** An iteration of a self-paced loop can finish without Claude scheduling the next one, and the loop can stop there. `CLAUDE_CODE_LOOP_KEEPALIVE` is the way to get one extra iteration about 20 minutes later.